The `cardputer-buddy` skill is one component of the cwc-makers plugin, published in Anthropic's `claude-plugins-official` GitHub repository. It covers iteration on the MicroPython app bundle that runs on the M5Stack Cardputer-Adv, a bundle made up of Claude Buddy, Snake and Hello. The skill assumes that provisioning is finished: it applies after the device has already been set up with `m5-onboard`, the skill in the same plugin that handles detecting, flashing and installing.